**Modelling the kinds of unfinished block**

A museum's audio-tour scripting tool validates every Claude response against a strict schema. The developer is adding support for replies that pause midway and needs to define the item that shows the unfinished piece.

With Resumable Messages, a Claude Platform beta (header `resumption-2026-10-08`), that item is in the `incomplete_content` list. Its type is one of these six:

- `incomplete_text`
- `incomplete_thinking`
- `incomplete_connector_text`
- `incomplete_tool_use`
- `incomplete_server_tool_use`
- `incomplete_mcp_tool_use`

Two details shape the schema. New types can be added, so the validator should tolerate an unfamiliar value and not reject the whole response. The list must also be allowed to be empty. A `redacted_thinking` block has no matching incomplete type, so a response that stops inside one returns an empty `incomplete_content`. The list is empty as well when the response stops between blocks.